**Q: I keep retyping the same review prompt in Claude Code. Can I save it as a shortcut and hand it a different file each time?**

Custom slash commands do this. As Anthropic's CLAUDE.md guide (November 25, 2025) explains, they store repetitive prompts as markdown files in the `.claude/commands/` directory, and the file name becomes the command. A file named `performance-optimization.md` is available as `/performance-optimization` in any conversation.

To pass specific files or parameters, commands support arguments through `$ARGUMENTS` or numbered placeholders like `$1` and `$2`. The guide's sample `performance-optimization.md` includes this slot:

````
**Code to review:**
```
$ARGUMENTS
```
````

The guide adds that command files need not be written manually, since Claude can be asked to create them.